A software agency built a recipe-planning chatbot on Claude Fable 5.2 and saved its conversations. For regression testing, a contractor replays those saved conversations through his own, unrelated account. He expects the model to see the same earlier reasoning that it had in production.

It will not. The API drops Claude Fable 5.2 `thinking` blocks, the blocks that carry the model's reasoning, when another account produced them. A conversation replayed through an unrelated account therefore runs without that earlier reasoning, and the test no longer reproduces the original context.

The remedy is to replay each stored conversation through the account that produced it, or through an account linked to it. For the agency, that means running the replay job against `claude-fable-5-2` under the production account or a linked one. Claude Mythos 5.2 thinking blocks follow the same rule.